The geothermal energy example in Anthropic's "Building with the Claude API" course demonstrates a direct prompt for Claude. The weaker prompt is a question: "I was reading about renewable energy and geothermal energy sounds neat. What countries use it?" The stronger prompt is an instruction: "Identify three countries that use geothermal energy. Include generation stats for each." The second version begins with an action verb and specifies both the count and the data wanted.